**Encrypting a Workspace's stored data with your own key**

An organization that has customer-managed encryption keys (CMEK) enabled can have the data stored for a Claude API Workspace encrypted with a key that it manages. First a key configuration is created with the External Keys API, and then that configuration is attached to the Workspace. The attachment is permanent, because the key can be neither removed nor swapped for another afterward. The write-once parameter that performs it is `external_key_id` in the beta Update Workspace method, `POST /v1/organizations/workspaces/{workspace_id}`.

```json
{ "external_key_id": "<ID from the External Keys API>" }
```